`StreamEvents`, `ListAutoPaging` and `stream.Next()` are called in exactly that order by a Go client reconnecting to a Claude Managed Agents session in progress. `StreamEvents` opens the event stream, which starts buffering. `ListAutoPaging` walks the past events while that stream stays open, so their IDs can be used to dedupe. `stream.Next()` begins reading live events only once the history is done.

```go
stream := client.Beta.Sessions.Events.StreamEvents(ctx, session.ID, anthropic.BetaSessionEventStreamParams{})
defer stream.Close()

history := client.Beta.Sessions.Events.ListAutoPaging(ctx, session.ID, anthropic.BetaSessionEventListParams{})
for history.Next() {
    // record history.Current().ID
}

for stream.Next() {
    // handle stream.Current() unless already seen
}
```